# How to reuse values in a Claude Approvals policy with `locals` and `use`

Claude Approvals reads `.claude/approvals.yml` to learn who must approve a GitHub pull request and when Claude may approve it. When several rules need the same value, name it once as a local.

**1. Define the value.** Add a `locals` key at the top of the policy file. Each local holds text, a number, `true` or `false`, a list, or one map.

**2. Refer to it with `"@name"`.** The quoted name works as the whole value of `paths`, a people list, `seats`, `verdict`, or `override`. It also works as a single item within `paths`, a people list, or `seats`. Conditions take the name without quotes of its own: `"pr/files_changed > @many"`.

**3. Copy a whole map with `use`.** A rule's `use` key brings in `verdict`, `override`, `if`, `paths`, `reuse`, `advisory`, and `findings` from the local.

```yaml
# .claude/approvals.yml
version: 1
locals:
  payments_owner: { count: 1, from: [acme/payments, "!pr/authors"] }
  strict:
    verdict: { claude: comments, seats: [{ count: 2, from: humans }, "@payments_owner"] }
rules:
  - purpose: "The payments API takes two people, one of them a payments owner."
    paths: ["services/payments/api/**"]
    use: ["@strict"]
  - purpose: "Everything else takes two people."
    paths: ["**"]
    verdict: { claude: comments, seats: 2 }
```

Here `payments_owner` is one set of people, placed as a list item in `seats`, and `strict` is a map that holds a complete verdict. The first rule copies `strict`, so a change under `services/payments/api/` needs two people, and one of them has to be a payments owner.

**4. Adjust the copy on the rule.** Anything you write on the rule wins over the copied value. Inside `verdict`, `findings`, and a `reuse` map, the replacement goes key by key. Any other key is replaced as a whole.